# Who verifies what in a self-built EFS bucket

A team that creates its Amazon S3 resources with its own tooling for customer-owned storage under Enterprise Frontier Safeguards (EFS, in beta on Claude Platform) shares verification with the Claude Console. The Console's **Test setup** covers some settings, and the team covers others by comparing them with the CloudFormation template.

| Setting | Verified by | Detail |
| --- | --- | --- |
| How default encryption names the KMS key | **Test setup** | Fails on an alias name, an alias ARN or a bare key ID; the key ARN is required |
| Required lifecycle rules | **Test setup** | Fails if one of the template's required rules is missing |
| Extra lifecycle rules | **Test setup** | Fails if another rule expires objects |
| The two bucket policy statements that refuse other setups' roles | **Test setup** | The only part of the bucket policy that it checks |
| Anthropic's use of the key through Amazon S3 | **Test setup** | The only thing that it confirms about the key |
| The rest of the bucket policy | Your team | Compare with the template |
| S3 Inventory configurations | Your team | Compare with the template |
| Key policy and key settings, such as rotation | Your team | Compare with the template |

The instruction for lifecycle rules is stricter than the test: copy the template's rules and add no others.

Both halves of the table depend on having the template. Download it from the **Create in AWS** step of the **Connect storage** dialog by selecting **CloudFormation**, then switch to **Your own tooling** and record the external ID and role ARNs. Copy every setting from it, including the lifecycle rules, the S3 Inventory configurations and the bucket policy.